While editing a protocol, a junior medical writer needs a sentence that says what counts as a prescription drug and which medicines sites must write down. She would prefer to start from standard wording.

Section 6.5, "Concomitant Therapy," of the NIH-FDA clinical trial protocol template offers some. The template is included with the clinical-trial-protocol skill in Anthropic's anthropics/healthcare repository, and its example text, provided as a guide to customize as needed, reads: "For this protocol, a prescription medication is defined as a medication that can be prescribed only by a properly authorized/licensed clinician. Medications to be reported in the Case Report Form (CRF) are concomitant prescription medications, over-the-counter medications and supplements." Under the template's rules for example text, she can use it as written, tailor it to her trial, or delete it if it does not suit the protocol.